Governance for Claude Code plan mode, as Claude Academy's AI-native SDLC playbook describes it, covers logging and approval. The plan and its revisions are logged together with who accepted the plan. Approval depends on risk: the engineer approves routine changes, and anything that the organization classes as higher risk goes to a tech lead or architect.